**So Claude can't actually place trades through the etoro connector, right?**

Right. The official etoro connector for Claude is read-only. It cannot place, close, copy or transfer, so Claude cannot use it to open a trade, shut an existing position, start copying or move anything out of your account. When you want to trade, Claude sends you to etoro, either the app or the web version, and you review and confirm the trade there yourself. What the connector does handle is information: your portfolio, open positions, balances, live and historical prices, and how Popular Investors are positioned.